An error-rate dashboard can look healthy while users of a Claude application receive empty or cut-off answers. One cause is a classifier refusal, which the Claude API returns with status 200 and `stop_reason: "refusal"`, outside what error rates measure. To make declined requests visible, keep two counters: one for refusals and one for responses that came from a fallback model, meaning a second model that was sent the declined request. The difference between the counters is the number to put an alert on.